Rosa, a release engineer at a game studio, has been told to containerize the service that fronts Claude Code for her team, and she needs to know which file goes inside the image.

For the Claude apps gateway, she builds her own image around the native `claude` binary from the standard Claude Code release. She downloads the Linux build for her image architecture from a pinned release:

```
https://downloads.claude.ai/claude-code-releases/<version>/<build>/claude
```

`<version>` is a release number from the Claude Code changelog, such as `2.1.309`. `<build>` is `linux-x64` or `linux-arm64`, and a musl-based image takes `-musl` appended. Her image is ARM and musl-based, so with that example version the address becomes:

```
https://downloads.claude.ai/claude-code-releases/2.1.309/linux-arm64-musl/claude
```

She verifies the download against the release's GPG-signed `manifest.json` before using it.